Building, releasing and securing software are the jobs of the DevSecOps platform behind one of the connectors on the Claude marketplace. The connector's listing calls it "a DevSecOps platform for building, releasing, and securing software", and the platform so described is CloudBees Unify. The CloudBees Unify MCP Server is the connector that opens it to an AI agent.